The finance lead at a software startup, Ibrahim, has asked marketing to trim the ad bill without hurting sign-ups. Nobody agrees on what counts as a poorly performing group of ads, and he wants a clear rule applied to every platform they use.

The Windsor.ai for Search Ads plugin for Claude has a slash command with such a rule built in:

```
/wasted-spend
```

It looks at ad groups on Google Ads, Microsoft Ads and Yahoo! JAPAN Ads and flags two kinds. The first kind spends without converting. The second kind converts, but at more than twice the account's cost per conversion. If an account averages $20 per conversion, the second test catches ad groups paying more than $40. The flagged ad groups are fixed after the user approves, so Ibrahim's team reviews the findings first.